Where should a generated event flyer be recorded so that reviewers see it beside the reply that made it? A developer of a conference-planning tool has been dumping Claude's flyers into a shared temp folder, and nobody can match them to cases.

For the `/claude-api hillclimb` eval report, a file the model produced is an output artifact, and it goes on the trace turn that produced it. A trace is the per-case conversation file, stored as a JSON list of turns. The eval runner first writes the flyer to disk under the variant directory for that round, such as `v2/`. It then points to the file with a `ref` relative to the flow root, the directory containing the variant folders:

```json
{"role":"assistant","content":"...","attachments":[{"kind":"html","ref":"v2/out/case_3.html"}]}
```

The full report viewer renders the flyer below that turn. The lite report links the trace file and renders nothing.